Dev owns a bike shop and wants his parts reorder automated. He has not run through it with Claude yet, and he would like to know what he will be asked so he can think it over first.

The capture guide for the `build-agent` skill in Anthropic's Small Business plugin has Claude ask about the last time the task was done. It lists five questions as producing the most useful answers:

- "What did you open first?"
- "Where did that number come from?"
- "What would make you stop and think here?"
- "What went wrong the last time this went badly?"
- "What would you never want this to do on its own?"

The guide says the last two matter most. Dev should not expect a longer interview, since the same guide caps Claude at three to five questions before it shows a draft.